An IT administrator at a game studio tracks the company's Anthropic workspaces in a spreadsheet. It drifts out of date whenever someone creates a workspace and forgets to tell her. She would prefer a small Go job that asks the API what exists.

The Anthropic Go SDK method for this is `client.Organization.Workspaces.List`. It accepts a context and an `anthropic.OrganizationWorkspaceListParams` query, and it calls GET /v1/organizations/workspaces. No workspace ID is passed, because the call covers the organization's workspaces as a whole. The result is paginated: the return type is `(*pagination.Page[anthropic.Workspace], error)`, a page of `anthropic.Workspace` values and not a plain slice.

```go
page, err := client.Organization.Workspaces.List(ctx, anthropic.OrganizationWorkspaceListParams{})
if err != nil {
	return err
}
// page is *pagination.Page[anthropic.Workspace]
```